An application that uses tools with Claude may need to cut both its latency and the number of tokens it consumes. One way to do so is to have Claude write code that makes the tool calls inside the code execution environment. This approach is called programmatic tool calling (PTC), and a Claude Cookbook recipe from November 2025 is devoted to it.